A developer building a checkout helper for an online bike shop, powered by Claude, is unsure what to track in testing besides answer quality. The product manager has one firm rule: a shopper must get an answer in under 10 seconds.

When designing grading for an eval of a Claude app, start from the menu of side-channel metrics, meaning per-case measurements recorded alongside output quality. The menu covers output length, tool-call count, refusals, hitting `max_tokens`, format adherence, cost and latency. Choose the ones that matter for this particular flow, and ask at the outset whether any has a hard product ceiling.

Here the 10-second rule is such a ceiling, so latency gets picked. If the helper replies in free text, format adherence can be skipped, since that metric applies to structured output.